# Worked example: pinning Opus to an Amazon Bedrock custom model ARN in Claude Code

A team serves Opus 4.7 through a Bedrock custom endpoint and wants Claude Code's `opus` alias to use it. They begin with the pin alone:

```bash
export ANTHROPIC_DEFAULT_OPUS_MODEL='arn:aws:bedrock:us-east-1:123456789012:custom-model/abc'
```

The `/model` picker now shows the whole ARN. Claude Code displays a model's name only for the exact ID of a model it knows, or when a `modelOverrides` entry maps a model to the ID, and neither is true here. Features are also at risk, because Claude Code enables effort levels and extended thinking by pattern-matching the ID, and ARNs often match nothing.

Three companion variables fix both problems:

```bash
export ANTHROPIC_DEFAULT_OPUS_MODEL_NAME='Opus via Bedrock'
export ANTHROPIC_DEFAULT_OPUS_MODEL_DESCRIPTION='Opus 4.7 routed through a Bedrock custom endpoint'
export ANTHROPIC_DEFAULT_OPUS_MODEL_SUPPORTED_CAPABILITIES='effort,xhigh_effort,max_effort,thinking,adaptive_thinking,interleaved_thinking'
```

The last line declares six capabilities:

* `effort` enables effort levels and the `/effort` command.
* `xhigh_effort` enables the `xhigh` level.
* `max_effort` enables the `max` level.
* `thinking` enables extended thinking.
* `adaptive_thinking` enables adaptive reasoning, which allocates thinking according to task complexity.
* `interleaved_thinking` enables thinking between tool calls.

Setting the variable replaces built-in detection for this pinned model, so anything omitted is turned off. Dropping `max_effort` from the list would disable the `max` level.

The context window is a separate question. For an ID it can't match to a model, Claude Code uses 1M by default, and the team would have to set the real window if the model behind the ID accepted less. Before v2.1.323 the assumed default for such IDs was 200K, so machines on those versions need `[1m]` appended to the ID to get 1M, provided the model accepts it.